**When I call Claude on behalf of a client, how does Anthropic know which client it is?** *I'm new to this and assumed I'd put our customer number somewhere in the request.*

Anthropic learns it from a request header named `anthropic-user-profile-id`. A user profile represents one of your end customers, and creating one with `POST /v1/user_profiles` returns an opaque ID that starts with `uprof_`. That issued ID is the header's value. Your own customer number isn't the right value for it; the profile has a separate `reference_id` field for that.

```text
anthropic-user-profile-id: uprof_011CZkZCu8hGbp5mYRQgUmz9
```

Include the header on every Claude API request you make for that end customer, not only the first one. On Amazon Bedrock, the ID goes in the request body instead.